`input_transformations` reports the thinking blocks that the API dropped from a request, provided the `thinking-binding-controls-2026-08-01` beta header is sent. After a conversation moves from Claude Fable 5.2 to a model that can't read some blocks, each dropped block is listed with:

```text
reason: "model_binding_mismatch"
```

The move can come from a router switch, a client-side retry, or a classifier refusal fallback. In all three cases the request succeeds, and the dropped input tokens are not billed.